**Q: Weird one. I accepted a plan in Claude Code and my session suddenly had a title I never typed. Where did it come from, and will it overwrite names I set?**

The title came from the plan. When you accept a plan in Claude Code's plan mode, the mode where Claude researches and proposes changes before doing the work, the session gets a generated title based on that plan.

Your own names are safe. The generated title applies only if you haven't already named the session. A session you named before accepting the plan keeps the name you gave it, so naming it first is the way to avoid a title based on the plan.